# How to adjust an edit that Claude proposes in VS Code

The Claude Code extension for VS Code opens a diff in the editor whenever Claude asks permission to edit a text file, as it does in the **Manual** permission mode. You can reshape the proposal before you approve it.

1. **Leave the diff alone as a file.** Until you answer in the chat panel, keep the diff open and don't save it. A save can accept the edit when you didn't mean to. Closing the diff might throw away your adjustments or reject the edit.
2. **Pick the changes to keep.** Under a change, click **Accept this change** or **Reject this change**. These buttons exist in diffs that have up to 100 changes. If the **New Look** setting is on, only one change shows the buttons at first, and they advance to the next change as you make each decision.
3. **Rewrite what is almost right.** Type directly in the diff to reword a change.
4. **Give your answer in the chat panel.** **Yes** applies the edit together with your adjustments. **No** rejects it.

## When the file is a Jupyter notebook

Notebook work adds one step on each side of the edit. Before you ask Claude for a change, save the notebook, which lets Claude work from your latest cells. After Claude has replaced a code cell, run that cell again to bring its output back. This early save applies to the notebook itself, before your request, and is different from saving an open diff.